**Can tools from an MCP server also get held for approval in Claude Managed Agents, and if so how does Java code see them?**

They can. An MCP tool call may pause for confirmation just as an agent tool call does, but it reaches your stream as a different event type. A loop that checks only `isAgentToolUse()` misses it. Add a dedicated branch that tests `event.isAgentMcpToolUse()`, unwraps the event with `asAgentMcpToolUse()`, looks for the `ASK` permission, and replies using `call.id()`:

```java
if (event.isAgentMcpToolUse()) {
    var call = event.asAgentMcpToolUse();
    if (call.evaluatedPermission().equals(Optional.of(BetaManagedAgentsAgentEvaluatedPermission.ASK))) {
        client.beta().sessions().events().send(session.id(), EventSendParams.builder()
            .addEvent(BetaManagedAgentsUserToolConfirmationEventParams.builder()
                .toolUseId(call.id())
                .result(BetaManagedAgentsUserToolConfirmationEventParams.Result.DENY)
                .build())
            .build());
    }
}
```

This sample denies, which suits an unattended run. Choose `Result.ALLOW` when a person or your rule approves the call.